**I append to `messages` from six different spots in my background-tool code, and it's a mess. Is there a cleaner layout?**

Route the writes through two functions. Anthropic's async tool loop tutorial, which calls the Claude Messages API directly because the SDK's tool runner doesn't support async tools, does this in Python. `add_response` stores Claude's reply, and `add_results` stores tool results. Both follow the async tools rules for sending a late result, which is the final result of a call that first got a `"status": "running"` answer.

```python
last_results: dict[str, ToolResultBlockParam] = {}

def add_response(content: list[ContentBlock]) -> None:
    if content:
        messages.append({"role": "assistant", "content": content})
        last_results.clear()

def add_results(results: list[ToolResultBlockParam]) -> None:
    if last_results:
        messages.pop()
    for result in results:
        last_results[result["tool_use_id"]] = result
    messages.append({"role": "user", "content": list(last_results.values())})
```

The loop and the shutdown code both use these helpers.